**`/zra/team` and `/zra/team/{teamId}` (Zoom Revenue Accelerator API)**

`POST /zra/team` creates a team in the Zoom Revenue Accelerator API and has the operation ID `CreateTeam`. An individual team is addressed at `/zra/team/{teamId}`, where three methods apply. GET returns team detail (`GetTeamDetail`), PATCH updates the team name (`UpdateTeam`), and DELETE deletes the team (`DeleteTeam`). These four operations fall under the Teams tag in the Revenue Accelerator reference of the partner-built Zoom plugin in anthropics/knowledge-work-plugins.